A staff engineer has been offered the lead on rewriting her company's core system in a new language. She hesitates, having watched a colleague's reputation suffer over a rewrite that never finished.

Anthropic's code migration guide, from July 16, 2026, recognizes this career risk in what it calls "formerly mega-projects." In the older pattern, an engineer could maintain two parallel codebases for quarters or years. If the end result reached only 90% parity with the original, the team had a bigger headache than when it started. Anthropic argues that migrations run with AI agents change the downside: "Now, the worst case scenario is you delete the branch and try again." By that argument, a failed attempt leaves her with a discarded branch rather than years of double maintenance.